In a Claude Team or Enterprise organization that requires review, the final say on how a submitted skill is offered belongs to the reviewer: an owner or a person permitted to review requests. They see the author's pick of Available to install, Installed by default, or Required preselected, may change it, and choose the audience, either everyone or specific groups. The author makes that proposal, with optional release notes, after opening the skill and clicking "Publish to org."